An ecology lecturer is preparing a grant application. Her week involves analyzing a table of survey counts, checking that the papers she cites hold up, drawing two charts, getting through a 200-page report, and hunting for US government money. She currently juggles five different tools.

One plugin covers this list: the **Claude Science** plugin, which is part of the **Claude Science: Research and analysis** set in Claude. It runs code on her data, finds and checks papers, makes figures, and reads long PDFs. It also downloads public datasets from Zenodo and finds US federal funding opportunities on Grants.gov.

To use one of this plugin's skills, which are instructions Claude loads for a task, she asks for what she wants, for example: "Use Claude Science to review the literature on this topic."